**I've been grouping the rows from `getContextUsage()` by checking their `name` strings, to separate used space from free space. Is that the intended approach in the TypeScript Agent SDK?**

It isn't. The `name` on each row is a display label, and rows should be classified on `kind` instead. The `categories` array holds the per-category token totals, and every entry's `kind` is one of `"used"`, `"free"`, `"buffer"` or `"deferred"`. Those are the same values that `SDKContextUsageCategory` uses.

```typescript
// q is the Query object that query() returned
const usage = await q.getContextUsage();
const usedRows = usage.categories.filter((row) => row.kind === "used");
```

The `kind` field requires Agent SDK v0.3.268 or later.